# Access request review: two IAM actions for the Compliance API

**Platform:** Claude Platform on AWS
**Request:** Grant an analyst and an administrator what each needs to work with Access Transparency events, the records written when Anthropic personnel view the organization's covered content.

**The administrator.** This person turns the Compliance API on. The control is the **Compliance API** toggle on the Compliance page, https://platform.claude.com/data-controls/compliance. To get there, the administrator signs in to the Claude Console from the AWS Console with the Admin role. The toggle works only if the IAM policy allows `UpdateComplianceSettings`.

**The analyst.** This person reads the Activity Feed, for which the IAM policy must allow `ListComplianceActivities`. The events of interest have the activity type `anthropic_access`, and the feed's filter for them is `activity_types[]=anthropic_access`.

| Task | IAM action |
| --- | --- |
| Use the **Compliance API** toggle | `UpdateComplianceSettings` |
| Read the Activity Feed | `ListComplianceActivities` |
| Both | Included in `AnthropicFullAccess` |

**Reviewer's question:** Could someone with the toggle permission stop the recording by switching the Compliance API off?

**Finding:** No. With the Compliance API off, the organization loses the ability to read Access Transparency events, but Anthropic goes on recording them. Once the toggle is on again, the Activity Feed returns them.

**Decision:** Allow `UpdateComplianceSettings` for the administrator and `ListComplianceActivities` for the analyst. A person who does both jobs is covered by the `AnthropicFullAccess` policy.